**What goes in a Claude Code managed CLAUDE.md**

The managed CLAUDE.md, the markdown instruction file that an organization deploys for all Claude Code users on a machine, is the home for three kinds of content: code style and quality guidelines, data handling and compliance reminders, and behavioral instructions for Claude. All three are behavioral guidance. The file shapes how Claude works but does not enforce anything in the way that managed settings do, since settings rules are applied by the client regardless of Claude's decisions.